Devon, a backend developer, wrote instructions that teach Claude his team's format for incident reports. He uploaded them, tried one request, got a good result, and is about to tell the on-call rotation that it's ready.

One request is a thin check. What Devon uploaded is a custom skill, and Anthropic's best practice is to test a newly uploaded skill with a few different prompts to ensure it works as expected. He could ask for an incident report by name, then paste raw outage notes and request a write-up, then describe the same task in casual wording.

When a test shows Claude not using the skill, he should confirm it is toggled on in his skills list, check that the description field clearly explains when to use it, and make sure the instructions are clear and well-structured. Code execution must also be enabled, since skills depend on it.